A data engineer at an insurance brokerage is designing a warehouse table for connector demand in the firm's Claude Enterprise organization. She needs to know which columns to create before the first load.

Her feed is the List Connector Request Requesters endpoint of the beta Connectors API, called with `anthropic-beta: ce-connectors-2026-09-16`. The response holds a `data` array, and each entry describes one request with these fields:

- `type`: always `connector_request_requester`
- `actor`: the member who asked, as a `user_actor`
- `created_at`: when the member asked, an RFC 3339 datetime string
- `directory_connector_id`: the directory connector's ID, prefixed `mcpd_`
- `resolution_id`: the decision that answered the request
- `resolved_at`: when it was decided
- `resolved_by`: who decided it
- `status`: `approved`, `denied` or `pending`

She makes the columns for `resolution_id`, `resolved_at` and `resolved_by` nullable, since each can be null. The Connectors API is not offered to organizations with HIPAA readiness enabled.